**Worked example: a custodian-only household with no IPS**

Suppose an advisor runs portfolio-rebalance-review, a skill in the Claude for Financial Advisors plugin, for a household whose only data source is its custodian. No investment policy statement (IPS) is on file, and nothing maps holdings to sleeves, the asset-class buckets used to measure drift from a target.

The household has a joint account, a Roth IRA and a third account whose registration indicates neither category. Under the skill's rule, the joint account is taxable, as an individual or trust account would be. The Roth IRA is tax-advantaged, like an IRA, rollover IRA, 401(k) or other retirement registration. For the third account, Claude is to state that the tax status is unknown.

The custodian reports broad security types, but Claude may not treat them as sleeves. The data-sanity gate accordingly returns `BLOCKING` for missing sleeve tags, as intended. Claude requests a target allocation and a sleeve mapping, or the IPS, and offers no drift figure, not even a what-if.

Next the advisor supplies a mapping but no target. If BlackRock Advisor Center is connected, Claude shows candidate model families and risk profiles for the advisor to pick from, choosing neither itself. After a pick, the drift table, derived figures, memo and Executive Summary carry the label "vs. advisor-selected illustrative model [name] — not a client IPS". If it is unconnected or the advisor declines, Claude asks for target bands.

With no IPS or model structure on file, the template table applies. Its rows are US Large Cap Equity, US Small/Mid Cap, International Developed, Emerging Markets, Investment Grade Bonds, High Yield / Credit, Alternatives and Cash, and its columns are Target %, Current %, Drift and $ Over/Under. Missing targets read "— pending target from advisor". Drift and $ Over/Under are computed only where both target and current weight are known.